**Q:** In Claude Managed Agents I allowed `docs.example.com` on `web_fetch`. The agent reads the docs, but fetching `api.example.com` gives `url_not_allowed`. They belong to the same site, so why the refusal?

**A:** Coverage only runs downward. An entry in `allowed_domains` or `blocked_domains` matches that domain and its own subdomains. `docs.example.com` therefore covers neither its parent `example.com` nor its sibling `api.example.com`. You can add `api.example.com` as a second entry, or list `example.com`, which takes in every subdomain. The prefix `www.` gets no special treatment: it is an ordinary subdomain, so the bare domain is the entry that covers both `example.com` and `www.example.com`.

```json
{ "type": "web_fetch", "name": "web_fetch", "enabled": true,
  "allowed_domains": ["docs.example.com", "api.example.com"] }
```